**My GitHub Actions job already saves GitHub's JWT to disk. Now I have to write the exchange call and a renewal timer for the Claude API myself, right?**

No, the Anthropic SDK does both. Under Workload Identity Federation (WIF), the JWT from GitHub is swapped for a short-lived Anthropic access token. With the WIF environment variables set on the job, construct the SDK client and give it no credentials. It reads the JWT from the path in `ANTHROPIC_IDENTITY_TOKEN_FILE` and performs the exchange when you send your first request. The access token that comes back is cached, and the client renews it on its own ahead of expiry. What remains your job is the file: each refresh reads it again, so a long job has to keep a current GitHub token there.